A freelance developer is wiring a client's scheduling tool to Zoom. She has a list of API calls the tool will make, but she does not know which permission string to request for each one, and she would like a lookup table that sits next to her code.

The Zoom plugin in Anthropic's knowledge-work-plugins GitHub repository ships one. The plugin lives at `partner-built/zoom-plugin`, and its OAuth skill includes the reference file `skills/oauth/references/granular-scopes.md`. A scope is the permission an OAuth app asks for, and this file pairs Zoom API endpoints with their granular scopes in tables grouped by product, such as Zoom Billing and Zoom Calendar. The file states that its content comes from developers.zoom.us/docs/integrations/oauth-scopes-granular/. She finds each endpoint by name and copies the scope listed beside it.